For `anthropic_beta_claude_tag_slack_workspace`, the Anthropic Terraform provider's documentation gives a way to check a Slack workspace before the first apply: import the workspace into Terraform, then run a plan to see what it already stores. The check matters because the first apply clears stored settings that the configuration leaves out, and a cleared value cannot be restored. Any stored setting that should be kept has to be added to the resource's `settings` argument.